A partnerships lead types in the email address of someone she met over coffee and worries the search will end if her company has never dealt with him.

It does not end there. When no Contact record matches, the Common Room plugin's contact-research skill has Claude say "Common Room doesn't have a record for this person." and then turn to Prospector, which is used to look up people not in the workspace, searching by name and company. What happens first depends on the input. With a name and company, the Prospector lookup proceeds. With only an email, as in her case, Claude uses its domain as the company and asks for the name. With only a LinkedIn URL, a Twitter/X or GitHub handle, or a bare name, Claude asks for the name and company, because Prospector can't be searched by email or profile URL.